A solo founder's scheduling app works after sign-in, then Zoom starts rejecting its calls because the credentials have run out. She wants the app to recover without her help.

Zoom error code `201` with HTTP 401 means the access token has expired. The partner-built Zoom plugin in Anthropic's knowledge-work-plugins repository handles it with this sample function:

```javascript
async function apiCallWithRetry(url, options) {
  try {
    const response = await fetch(url, options);
    
    if (response.status === 401) {
      const error = await response.json();
      
      if (error.code === 201) {
        // Token expired - refresh and retry
        const newToken = await refreshAccessToken();
        options.headers['Authorization'] = `Bearer ${newToken}`;
        return await fetch(url, options);
      }
    }
    
    return response;
  } catch (error) {
    console.error('API call failed:', error);
    throw error;
  }
}
```

The function checks both `response.status === 401` and `error.code === 201`, so other 401 errors don't trigger a refresh. On a match it calls `refreshAccessToken()`, sets the `Authorization` header to `Bearer` plus the new token, and retries the request once. The sample calls `refreshAccessToken()` without defining it.